`aws-region` on the AWS sign-in step selects the region for the Claude Security GitHub Action on Amazon Bedrock, and the sample workflow sets it to `us-west-2`. Changing it moves the scan to another region. If the new region's prefix is not `us.`, the prefix must also be changed in the IAM policy and in both model lines, which in the sample read:

```yaml
          default_sonnet_model: us.anthropic.claude-sonnet-5
          default_opus_model: us.anthropic.claude-opus-4-8
```